Input billing in Resumable Messages (beta) includes the turn's own earlier output. A resuming request continues a paused Claude turn, and any prior output the model sees on it is charged as input. How it is counted depends on the block. The incomplete block, the one cut short by the pause, goes into `input_tokens`. When prompt caching is in use, complete blocks up to a cache breakpoint are recorded as cache writes or cache reads.